A data scientist working in a sandboxed Claude Code session sees a changed file in the side pane, but `No diff content` appears where its changes should be. This comes from a protection in the bundled build of the diff mod, the `/diff` plugin. In sessions such as sandboxed ones, it switches off the filter drivers named in the repository's own config before git reads the working tree. A file under a switched-off driver shows that message because its hunks would show the file's plain text against the form git stores.

Under the same protection, a git command that may read the working tree does not run at all when the repository's config:

- cannot be read in full;
- has an `includeIf` other than `gitdir:` or `gitdir/i:`;
- names a git-lfs extension; or
- names a driver that cannot be switched off.